Before choosing a model for a crop-rotation advisor, its developer wants to know which Claude models apply rules about reusing reasoning sent back from earlier turns, and whether those rules are settled enough to build on.

The feature is preserved thinking, which determines whether a model can use a thinking block (Claude's reasoning from a previous turn) that the code returns. Its status is stable, and nine model IDs support it:

```text
claude-fable-5-2
claude-mythos-5-2
claude-fable-5-1
claude-mythos-5-1
claude-opus-5-6
claude-opus-5-5
claude-sonnet-5-6
claude-sonnet-5-5
claude-haiku-5-5
```

If the advisor uses any of these, it should send assistant turns back exactly as the API returned them and only add to the conversation. On these models, a change to `system`, `tools` or an earlier message can get a 400 error.